A bookkeeping product's agent writes a ledger export with a command that deletes its temporary files on exit. Now and then a truncated CSV turns up, with the temporary files still beside it.

The exit handler never got its chance. In a cloud environment for Claude Managed Agents with async tools (beta, header `managed-agents-2026-04-01`), ending a script takes down more than the script. The server also ends the command that the script was running and any background processes that command launched. This applies when the agent chooses to end the script, and equally when the server ends it because the thread's open scripts passed their memory limit.

The command has no opportunity to clean up, so locks and half-written files can remain. Later steps should check the export for completeness and expect stale locks.